**Q: Does an existing Google Cloud role already include what a Safety Cases caller needs?**

Yes. On Claude Models on Google Cloud (Anthropic managed), `roles/claude.admin` includes the IAM permissions for Safety Cases, which are what a caller of the beta Safety Cases API must have.

Be selective about who receives them. These permissions cover every workspace, so granting them, through this role or otherwise, isn't a single-workspace grant.

The caller authenticates with Google Cloud credentials, not with a Claude API key. The Compliance API must be turned on first, and requests go to the base URL without the workspace, followed by a path such as `/v1/compliance/review/cases`. To verify the setup, list Safety Cases and look for a 200 response, which counts even if the list is empty.